**I just started using Claude Code in VS Code and keep losing good answers in long chats. Can I pin them somewhere? And can I see what I picked when Claude asked me questions?**

Claude Code 2.1.286 added both to VS Code. Bookmarks let you save Claude's responses and keep them in view in a Bookmarks side panel. For questions, the conversation now records what Claude asked and how you answered: after you answer a question card, a Questions row shows each question with your picks. Question cards in the chat panel also gained option previews, in which the highlighted choice's mockup or snippet shows beside or under the options.